**I customized one of the built-in starter themes pretty heavily in Claude Design. Since I edited it so much, it counts as my own and will move to Claude, yes?**

Unfortunately, editing doesn't change that. A design system made from a built-in starter theme isn't moved from standalone Claude Design (claude.ai/design) to Claude, even if you've edited it. Empty design systems are left out of the move as well. So neither an empty design system nor one based on a starter theme will show up in Claude after a move, and the standalone site closes on December 14, 2026.